A retired science teacher named Greta wants to start mailing short astronomy notes to friends. She has just connected tinysend to Claude through the Tinysend plugin from the Claude marketplace. She has no newsletter yet and is unsure what happens when she sends something.

The plugin includes a skill for this first moment, tinysend-onboarding. It tells Claude to do three things: find the newsletters this connection may use, offer to start one when there are none, and say what sending does. In Greta's case the search would find nothing, which is the condition for the offer to start a newsletter. The explanation of sending addresses her other worry.

The skill is meant for use when the person first connects tinysend or asks what it can do. Greta fits the first case already, and she can also simply ask what tinysend can do.